**Comparison: how three regulatory regimes treat changes to AI systems**

Anthropic's Enterprise AI Transformation Guide for Life Sciences describes several regulatory frameworks, and three of them address what happens when a system is modified.

| Framework | What it covers, according to the guide | How changes are handled |
|---|---|---|
| GxP (Good Practice) and 21 CFR Part 11 | Software that supports regulated development and manufacturing; Part 11 concerns electronic records and signatures | Change control documents and reviews modifications before they reach a regulated environment |
| FDA oversight | AI that meets the definition of a medical device, including software as a medical device (SaMD) | Modifications are managed under a predetermined change control plan |
| EU AI Act | Certain life sciences AI systems classified as "high-risk" | Change logs form part of the technical documentation |

Under GxP and 21 CFR Part 11, the guide lists change control among the things to build in from the start. The order matters: documentation and review come first, and the modification enters the regulated environment afterward.

For the FDA, AI that qualifies as a device requires clearance or approval before deployment. The predetermined change control plan is one of six key considerations that the guide names. The other five are pre-market submission requirements, clinical validation, labeling, post-market surveillance, and adverse-event reporting. Anthropic advises planning governance with future oversight in mind even when an organization's first applications don't qualify as devices.

Under the EU AI Act's high-risk requirements, change logs sit beside design, data characteristics, testing, and instructions for use. All of this technical documentation must be maintained throughout the system's lifecycle.